The phrase "value before credentials" names an ordering rule in Claude Managed Agents onboarding: the user goes from an idea to a runnable session before any request for authentication is made. A session is one run of the hosted agent. The rule holds in two places, the Console quickstart and the `/claude-api managed-agents-onboard` flow. In the command's flow, a needed credential is still mentioned during agent design, but collecting it waits until session setup.